**Q: I just installed the bio-research plugin and I work with ATAC-seq data. Does it have anything on nf-core/atacseq, and which release is it written for?**

Yes. The nextflow-development skill in the bio-research plugin, which lives in the GitHub repository anthropics/knowledge-work-plugins, includes a reference for the nf-core/atacseq pipeline. It is written for version 2.1.2, whose official documentation is at https://nf-co.re/atacseq/2.1.2/. Its commands carry that version, as in this one:

```bash
nextflow run nf-core/atacseq -r 2.1.2 -profile test,docker --outdir test_atacseq
```

Before moving to a newer release, the reference advises two steps. Look for breaking changes on the pipeline's GitHub releases page, https://github.com/nf-core/atacseq/releases, and then update the version number in the commands.